**Q: I'm moving my Claude API app from my laptop to a cloud host. Do I just upload my .env file along with the code?**

Better not. In cloud environments, encrypted secret storage is preferred over dotenv files, which are the `.env` files that hold secrets locally. The best practice is for your application to receive the Claude API key through an environment variable. When you deploy, add the key to your provider's secret management solution and let it pass the key to the app as an environment variable, so you don't share it by accident.

The steps depend on the host, so check your provider's documentation, whether that is AWS, GCP, Azure, Vercel or Heroku. Some providers have more than one secure way to inject environment variables.